An effort level saved for one model can follow the user to another in Claude Code, on the condition that nothing is saved for the new model. Version 2.1.332 brought in this behavior, and it is tied to where the change of model comes from: switches made in the Claude mobile app or on claude.ai.